**How session-child metric pass-through works**

Session-child metric pass-through is how a Claude Code self-hosted runner at `--capacity` above one exposes the OpenTelemetry metrics of the child process that each session runs in. The runner rewrites the child's exporter so that it pushes over OTLP to a loopback-only receiver on the health port. Every series gets tagged with `session_id` and `client_platform` labels. When a session ends, the runner evicts that session's series. The rewrite doesn't apply at the default `--capacity 1`. Self-hosted environments are in public beta on Team and Enterprise plans.